**Mouse wheel scrolls way too fast in Claude Code. Fix? I sometimes work in a JetBrains IDE, if that matters.**

Run `/scroll-speed`, which lets you tune how fast the mouse wheel scrolls through an interactive control. Your IDE does matter, because the command has two limits. First, it exists only when Claude Code is using fullscreen rendering. Second, it isn't available in the JetBrains IDE terminal. So for the sessions you run inside JetBrains, `/scroll-speed` won't help you, while a fullscreen session in another terminal can use it.